The lead of a Claude Code agent team is the session that coordinates work, assigns tasks and synthesizes results from teammates, which are separate Claude Code instances. Sometimes it starts implementing tasks itself instead of waiting for the teammates. A user who notices this can correct it with a prompt:

```text
Wait for your teammates to complete their tasks before proceeding
```

Agent teams are an experimental feature and are disabled by default.